A homebrewing supply store runs its advice bot on `claude-opus-5-5` and wants refused questions passed to `claude-opus-4-8` without paying the write price again for cached input. Fallback credit, a Messages API beta, handles this. In the Python SDK:

```python
import anthropic

client = anthropic.Anthropic()
messages = [{"role": "user", "content": "Why did my fermentation stall?"}]

def send(model, messages, token=None):
    return client.beta.messages.create(
        model=model,
        max_tokens=1024,
        cache_control={"type": "ephemeral"},
        messages=messages,
        fallback_credit_token=token or anthropic.omit,
        betas=["fallback-credit-2026-07-01"],
    )

response = send("claude-opus-5-5", messages)
details = response.stop_details
if details and details.type == "refusal":
    token = details.fallback_credit_token
    response = send("claude-opus-4-8", messages, token)
print(response.model)
```

Because one helper makes both calls, the beta and `cache_control` appear on each. `anthropic.omit` leaves the parameter out on the first call and whenever a refusal has no token. The check confirms that `stop_details` exists and has type `"refusal"` before the unchanged messages are resent. The retry must go out within 5 minutes.